`MAX_TOTAL_SUBTASKS` and `MAX_CONCURRENT` govern different stages of a fan-out in Anthropic's Python orchestration mode example for the Claude API. The first limits how many subtasks the model may queue in one call to the Workflow tool, 200 in a normal run. The second limits how many subagents run simultaneously, and the sequential PHP port ignores it. Together they allow a big plan without a launch of everything at once.

```python
MAX_CONCURRENT = 10
DOC_TEST_MODE = bool(os.environ.get("DOC_TEST_MODE"))
MAX_TOTAL_SUBTASKS = 2 if DOC_TEST_MODE else 200
```